Kwame tests software for a utility company's customer portal. He is reading the sample code that his team copied for browser sharing and wants to know how long a login token stays good, so he can plan a test around it.

In the partner-built Zoom plugin's Cobrowse SDK token examples, found in Anthropic's knowledge-work-plugins repository, the lifetime is one hour. Two claims in the JWT (JSON Web Token) payload set it:

```javascript
iat: Math.floor(Date.now() / 1000),
exp: Math.floor(Date.now() / 1000) + 3600
```

The `iat` claim is the issued-at timestamp, here the current time in seconds. The `exp` claim is the expiration timestamp, the same value plus 3600 seconds. Both the customer example and the agent example use these two lines. One hour is the value that the examples choose, while the plugin's stated security rule is to use reasonable expiration times.